The operations lead at a publishing house connected the company's document store to Claude and now wants to see what Claude pulled in from it. The Compliance API activity feed (`GET /v1/compliance/activities`) records this as `claude_file_imported`, an activity written when Claude downloaded a file, or part of one, from a connector.

`mcp_server_id` identifies the connector (MCP server) the file came from, for example "mcpsrv_01Ab...". `size_bytes` is the size of the whole file in bytes, even though the activity can cover a partial download. To tie a download to a conversation, she reads `claude_chat_id`. It is null if the file wasn't downloaded for a chat, if the chat is incognito, or if the chat couldn't be confirmed, so a null value alone does not prove that no chat was involved.